Five stages lead from a URL and a plain-English description to a finished Scrapy spider in Claude Code. First the extraction schema is defined, and next the structure of the website is analyzed. A Scrapy project is created third, page object code is generated fourth, and the spider is assembled last. A user is walked through this sequence after running `/scrape`, a command of the Zyte Web Data plugin, as its marketplace listing describes.